The team-chat skill of the Zoom plugin, a partner-built Claude plugin in Anthropic's knowledge-work-plugins repository, lays out a four-step pattern for Zoom Chatbot API slash commands:

1. The developer configures `/yourcommand` in the Chatbot feature settings.
2. A user runs the command in Team Chat.
3. The app's webhook receives `bot_notification` (or an equivalent event) carrying the command text.
4. The app parses the arguments and responds with a message card.

The first step is setup, and the other three describe one use of the command.